Anders, a market research consultant, has a folder of past reports that clients liked. He struggles to put into words what makes them good, and he doesn't know what else to hand over when teaching Claude his process.

Building a Claude plugin, a group of files that teaches Claude a specific job, offers a simple framework for what to share. His knowledge, judgment calls and repeatable tasks become skills, the workflows that shape how Claude works. His data sources become connectors, the links to his tools. Existing documents and sample deliverables are worth sharing too, since Claude maps them to the relevant parts of the plugin.

For the hard-to-describe style, he can upload an example report or point Claude to one in a connected drive. Claude picks up its structure, emphasis and formatting directly. Plugins come with all paid Claude plans.